**Q: My script joins Claude Enterprise per-user cost rows to our staff list by email, and some rows have no email. I assumed that meant "left the company." Right?**

That assumption doesn't hold. The legacy endpoint `GET /v1/organizations/analytics/user_cost_report` still returns `actor.email_address` for most users who are no longer members of the organization or its associated organizations. The field is null when the account has been deleted, and for system-minted service accounts, which have no person's mailbox behind them (check `actor.name` for those). It can also be withheld, appearing as null, for a user who is no longer a member.

Joining on `actor.user_id` avoids these gaps. This endpoint needs a Claude Enterprise plan and an API key with the `read:analytics` scope.